**Where does the blurb shown for my Claude Code plugin come from, and what does the version number do for people using it?**

Both come from the plugin's manifest, `.claude-plugin/plugin.json`. The `description` field is the text users see for your plugin in `/plugin`. The `version` field keeps users on that version until you, the author, change it. Here is a manifest with both:

```json
{
  "name": "my-plugin",
  "version": "1.0.0",
  "description": "Review, formatting, and database tools for this team"
}
```

With this file, `/plugin` shows "Review, formatting, and database tools for this team", and users stay on `1.0.0` until you edit that value. Neither field is mandatory, since `name` is the only one the manifest requires.